`allow_mcp_servers` and `allowed_hosts` each fix the same failure in Claude Managed Agents (beta). On a `limited` cloud environment where `allow_mcp_servers` is `false`, an agent that declares an MCP server on an unlisted host makes session creation fail with a 400 error. Setting the flag to `true` resolves it, and so does listing the host. Here are the two alternatives as Python SDK `networking` values:

```python
# List the server's host
{"type": "limited", "allowed_hosts": ["mcp.example.com"]}

# Or allow the MCP endpoints configured on the agent
{"type": "limited", "allow_mcp_servers": True}
```